design-automation is the skill in the Workflow Builder for GoHighLevel plugin, listed in the Claude marketplace, that builds new workflows. It takes a plain description and produces a complete GoHighLevel workflow with a trigger, waits, conditions and ready message texts. The skill checks the result and, after the user approves, saves it as a draft. According to the plugin's listing, going live takes a separate yes.